A pharmacist who advises a claims review team asks which public drug data the screening draws on and how often each set is refreshed, so she can judge how current it is.

In the fraud-detection skill of Anthropic's `anthropics/healthcare` repository, two detectors (the deterministic checks run over claims) use Medicaid pharmacy datasets. Detector D23 uses NADAC, which is drug acquisition cost data. It is published weekly, under a dated filename that follows this URL hint:

```
download.medicaid.gov/data/nadac-…-<MM-DD-YYYY>.csv
```

Detector D16 uses State Drug Utilization Data, a dataset on data.medicaid.gov that is annual and broken out per state × NDC × quarter. Cost data therefore refreshes each week, while utilization data arrives once a year. Both are fetched on demand for their detector rather than through the skill's bulk `SOURCES` list.